Completion messages from async hooks stopped appearing by default in Claude Code on March 13, 2026. They were hidden, not removed: transcript mode still showed them, and so did the `--verbose` flag. Users asked to confirm a hook also gained more information that day, because the permission prompt started labeling the hook's origin as settings, plugin, or skill. Both hook changes shipped in version 2.1.75.